**Does Delight.ai use Claude Code just for everyday coding, or is it part of how the agents get tested?**

It is central to testing. Clara Park, a software engineer on Sendbird's AI/ML team, said: "We've essentially built our whole debugging and regression testing workflow on Claude Code." The team uses Claude Code to build the internal tooling that gets each Delight AI deployment ready for production. According to Park, the workflow lets them test customer support agents at scale and catch issues before those issues reach customers, which they couldn't really do before. Anthropic's case study on Delight.ai lists this among its headline results: every customer deployment is regression-tested through internal tooling built with Claude Code.